**Parameters of `/v1/oauth/revoke`**

A `POST` to `https://auth.claude.com/v1/oauth/revoke`, the revocation endpoint of Claude Platform OAuth (beta), carries the client authentication parameters and exactly one target:

- `connection_id`, an `ocon_` ID, ends one of the app's connections.
- `user_profile_id`, a `uprof_` ID, ends all of the app's connections on that user profile.
- `token`, an access or refresh token, ends the connection it belongs to and all of that connection's tokens.

`token_type_hint` is accepted and ignored. An access token approved under the deprecated `org:billing_attribution` scope ends only itself.